To enable full-text search for a specific docset from Claude, the tool is `enable_docset_fts`. Finding out which docsets are installed is the job of `list_installed_docsets`, searching documentation and code snippets goes through `search_documentation`, and fetching a full documentation page uses `load_documentation_page`. Docsets are the documentation sets in Dash, the macOS API documentation browser, and these four tools together make up the Dash plugin in the Claude marketplace.